**Q: Both tool-change beta headers, or just one?**

One is enough. On the Claude Messages API, `inline-tools-2026-09-15` enables defining tools by value inside a mid-conversation `role: "system"` message, and it also enables adding and removing tools by reference, meaning `tool_addition` and `tool_removal` blocks that name a tool declared in `tools`. A request carrying it has no need for `mid-conversation-tool-changes-2026-07-01`. In the Python SDK's `client.beta.messages.create` call, pass:

```python
betas=["inline-tools-2026-09-15"]
```

Check your platform first. The inline header works on the Claude API, Claude Platform on AWS, Claude Models on Google Cloud (Anthropic managed) and Microsoft Foundry. Amazon Bedrock and Claude Models on Google Cloud (Google managed) accept only `mid-conversation-tool-changes-2026-07-01`.